**Remove Workspace From Service Account and its mirror**

Remove Workspace From Service Account, in the Claude API's beta organization API, mirrors another endpoint that removes a service account from a workspace. The difference lies in which side the path is addressed from:

```
DELETE /v1/organizations/service_accounts/{service_account_id}/workspaces/{workspace_id}
DELETE /workspaces/{workspace_id}/service_accounts/{service_account_id}
```

The first line is Remove Workspace From Service Account, addressed from the service-account side. The second line is the endpoint that it mirrors, where the workspace comes first in the path.